Sixty percent of control patients are expected to succeed, and 75 percent of treated patients. A dermatology fellow has both estimates but is unsure which goes where when her trial's enrollment is calculated.

Her endpoint is binary: a proportion, success rate or response rate. For a superiority trial with a binary endpoint, the clinical-trial-protocol skill in Anthropic's life-sciences repository runs its calculator with `--type binary`. The control-group proportion goes in `--p1` and the treatment-group proportion goes in `--p2`, each written between 0 and 1.

```bash
python scripts/sample_size_calculator.py \
  --type binary \
  --p1 0.60 \
  --p2 0.75 \
  --alpha 0.05 \
  --power 0.80 \
  --dropout 0.15 \
  --design superiority \
  --output waypoints/02_sample_size_calculation.json
```

This example uses the defaults for `--alpha`, `--power` and `--dropout`, which the fellow can replace with her own values. The output file is `waypoints/02_sample_size_calculation.json`.